The chart list in the report template of Anthropic's initiating-coverage skill (anthropics/financial-services repository) assigns three charts to page 1. The first is a line chart of the revenue or ARR (annual recurring revenue) growth trajectory, covering both historical and projected figures. The second is a key metrics dashboard drawn as a multi-panel chart. The third shows either market positioning or margin progression.